With workspaces and channels already collected, a developer at a theater ticket co-op has half an audit. Her report shows how Claude is configured in Slack but not which connectors and repositories are attached where.

The Claude Tag API (beta, Claude Enterprise organizations only) supplies the other half through Bundles, which are named sets of access. She calls List Bundles, then lists each Bundle's targets (its attachments), reading every page. The join has two cases. A target's `slch_` ID matches one channel. A target's `slws_` ID matches a workspace and that workspace's channels.

The result still has gaps, so she checks claude.ai too. Targets omit attachments to the Slack defaults or to rules that cover many channels, the API leaves out Bundles that Claude Tag manages, and channel lists hold only channels that are set up.